**Rules that depend on the target branch or repository visibility**

To treat pull requests into release branches differently, a Claude Approvals rule tests the target branch, which is exposed as `pr/base`. To react to whether the repository is `public`, `internal`, or `private`, it tests `settings/repo_visibility`, for example `"settings/repo_visibility = public"`. Here the first rule covers release branches, and the second, with no `if`, still applies when the condition is false.

```yaml
# in .claude/approvals.yml, under rules
  - purpose: "A change into a release branch takes two people."
    paths: ["**"]
    if: "pr/base = 'release/**'"
    verdict: { claude: comments, seats: 2 }
  - purpose: "Any change takes one person."
    paths: ["**"]
    verdict: { claude: comments, seats: 1 }
```